"Remote Control isn't enabled for this account" means Claude Code checked Remote Control availability for the account you're signed in with and the check came back off. Most often the cause is cached entitlements that are out of date after a plan change. Refresh them by signing out and back in:

```bash
claude auth logout
claude auth login
```

If you're on an old version of Claude Code, update it as well.